**Is there somewhere I can see what an MCP "prompt" feels like to an end user?**

Yes, Claude's official chat interface has a visible example. The conversation starter buttons below the chat input, with labels such as "Career chat", illustrate the prompt primitive of the Model Context Protocol (MCP). A prompt is a predefined workflow that the user controls. With these buttons, the person decides to click, and the click begins a predefined interaction. That user decision is what marks them as prompts. MCP's other two primitives have different controllers: tools are called when Claude decides to call them, and resources are fetched when the application decides to fetch them.